`MessageCreateParams::new` in the Rust SDK takes three positional arguments: the model ID, then the messages, then the max tokens. For Claude in Amazon Bedrock on `bedrock-mantle`, those parameters go to a client built by `bedrock_mantle::ClientBuilder::from_env()` from the `anthropic::platforms::bedrock_mantle` module, with `.region()` setting the AWS region. Calling `message.text()` on the result gives the reply text.

```rust
use anthropic::{
    platforms::bedrock_mantle,
    types::messages::{MessageCreateParams, MessageParam},
};

let client = bedrock_mantle::ClientBuilder::from_env()
    .region("us-east-1")
    .build()?;

let question = MessageParam::user("What is a borrow checker?");
let params = MessageCreateParams::new("anthropic.claude-opus-5-5", [question], 1024);
let message = client.messages().create(params).await?;
println!("{}", message.text());
```